There are two points in a Claude API exchange at which the Anthropic SDK lets a developer's code step in: ahead of the HTTP client sending the request, and once the HTTP client has the response. Code placed at those points can intercept the SDK's traffic and modify it. A single hook covers both points, and it goes by two names, middleware and interceptor.